**Q: A long contract landed on my desk this morning. Can Claude in Word give me the main deal terms and point out anything unusual?**

Yes. Open the contract in Microsoft Word and ask Claude for Word, Anthropic's Word add-in, for the overview first: "Summarize the key commercial terms: parties, term, governing law, and anything off-market." To see where the contract departs from the norm and what matters most, follow with "Flag provisions that deviate from standard market position, ranked by severity."

Check the results against your firm's playbook and standard positions, because the add-in is not recommended as a replacement for legal judgment. Use it only with documents you trust. Files from external sources, such as counterparty files or email attachments, can contain hidden instructions that manipulate the add-in.